Birdwatchers plan multi-week trips with a Python assistant that reasons about routes and searches the web for sightings. Old reasoning and old search results both crowd the context, and the developer wants a different retention amount for each.

Context editing, in beta on the Claude API, allows thinking block clearing and tool result clearing in one request. Each gets its own object in `edits`, and the thinking strategy must come first:

```python
response = client.beta.messages.create(
    model="claude-opus-5-6",
    max_tokens=16000,
    messages=messages,
    tools=[{"type": "web_search_20250305", "name": "web_search", "max_uses": 5}],
    betas=["context-management-2025-06-27"],
    context_management={
        "edits": [
            {
                "type": "clear_thinking_20251015",
                "keep": {"type": "thinking_turns", "value": 2},
            },
            {
                "type": "clear_tool_uses_20250919",
                "trigger": {"type": "input_tokens", "value": 50000},
                "keep": {"type": "tool_uses", "value": 5},
            },
        ]
    },
)
```

The two `keep` values use separate units. `thinking_turns` counts recent assistant turns that keep their thinking, including the turn in progress, while `tool_uses` counts recent tool use/result pairs.